Newcomers to the Claude API who open the Claude Cookbooks (anthropics/claude-cookbooks on GitHub) are advised to begin with a course that gives them a solid foundation. The README makes this recommendation among its prerequisites and links to the anthropics/courses repository, where the folder `anthropic_api_fundamentals` holds the material. The name of that course is Claude API Fundamentals.